**Q: New to this. What is EFS on Claude Platform, and does it count as zero data retention?**

EFS stands for Enterprise Frontier Safeguards, and yes, it is zero data retention (ZDR). In a workspace that uses EFS, the workspace's Sealed Safety Data is written to storage that you, the customer, own. EFS is in beta.

It is separate from legacy zero data retention (Legacy ZDR), and the difference shows up with customer-managed encryption keys (CMEK). On Claude Platform, a key can be attached to a workspace that uses EFS, whereas CMEK and Legacy ZDR can't share a workspace.